**`user_message_uuid` on a turn's first reply**

From TypeScript Agent SDK v0.3.246, Claude Code sets `user_message_uuid`, the `uuid` of the message being answered, on the first reply of a turn, so you can bind the reply to your message before the result arrives. The first assistant message carries it. With `includePartialMessages`, so does the first stream event whose `event.type` isn't `ping`. Behavior differed before v0.3.269: with `includePartialMessages`, only that first stream event had the field, or the first assistant message when the turn streamed nothing.